**What's a "storage destination" in the Claude Console, and is connecting one enough for my workspace to use it?**

A storage destination is a bucket you've connected under **Storage destinations** on the Data retention page of the Claude Console (https://platform.claude.com/data-controls/retention). Connecting is the first step in using your bucket with Enterprise Frontier Safeguards (EFS, in beta). The second is selecting the destination for a workspace. Choose it under **Sealed Safety Data storage** for the encrypted prompts, responses and model reasoning, or under **Safety Case and Transcript storage** for the readable Transcripts and Safety Cases your team reviews. If the workspace uses both settings, pick the same bucket for each.